Refusal fallbacks are an opt-in feature of the Claude API, meaning nothing happens unless the request asks for them. Leave them out and a refused request simply stops. For that reason, new code targeting Claude Fable 5.2 (`claude-fable-5-2`) should send the server-side `fallbacks` parameter by default. In the Anthropic Ruby SDK it goes on the beta messages call with a beta header. Providers without server-side support are the exception: there `fallbacks` is omitted and SDK middleware does the retry.

```ruby
client.beta.messages.create(
  model: :"claude-fable-5-2",
  max_tokens: 16000,
  fallbacks: [{model: "claude-opus-4-8"}],
  messages: [{ role: "user", content: "Summarize the key points" }],
  betas: ["server-side-fallback-2026-07-01"]
)
```